In the Orla Finance Ai Recipes plugin on the Claude marketplace, orla-recipe-approval-matrix is the skill that checks who in a company can do what with payments and records. It looks at who can start, send and approve payments, who can change payees' bank details, who can book transactions and who can manage the team. For each proposer, it walks the payment approval rules band by band.